**Porting a RAG prototype to Managed Agents: can my retrieved documents stay in the user turn?**

*On the Claude Messages API, I put `search_result` blocks right in the user message. I assumed every Claude Platform product takes them the same way.*

They differ. A `search_result` block, which wraps your own content with a source and title so that Claude can cite it, has two entry points in the Messages API: inside a tool result, or as top-level content in a user message. Your prototype uses the second. Managed Agents accepts these blocks only in tool results, so your retrieval has to move behind a tool. There, set `citations.enabled` to `true` in each `search_result` block, and be aware that `agent.message` events don't include citations.